Company, country, ETF, market, portfolio and sentiment each have a tearsheet (summary sheet) tool of their own in one financial research entry of the Claude marketplace. For a portfolio the tool is `bigdata_portfolio_tearsheet`, and for sentiment it is `bigdata_sentiment_tearsheet`. The other four are `bigdata_market_tearsheet`, `bigdata_etf_tearsheet`, `bigdata_country_tearsheet` and `bigdata_company_tearsheet`. These tools belong to Bigdata.com.